The infrastructure engineer for a freight quote agent sets up a firewall outside the container that holds the browser. Tests against private addresses now fail as intended, but a test page that links to `127.0.0.1` still reaches a debug server running inside that container.

For a browser driven by the beta browser toolset in Anthropic's Python or TypeScript SDK, egress rules on the container are one of the safety steps. They limit outbound traffic at the network level, can block link-local and private addresses, and cover what no URL check can see. They have an exception: rules enforced outside the container can't block loopback, meaning `localhost` and `127.0.0.1`.

The engineer should keep the egress rules and not count the external firewall as loopback protection. The driver should also intercept requests and check each one with the same rules as the URL policy.